At a regional bank, Entra Conditional Access admits only compliant devices. Some employees sign in to Claude Desktop on 3P without trouble while others are blocked, depending on which browser they set as default. Samir has been walking people through browser changes one at a time.

He should move sign-in to the OS identity broker, the operating system's built-in Microsoft sign-in component: Web Account Manager on Windows, and Intune Company Portal with the Microsoft Enterprise SSO plug-in on macOS. It is the most reliable flow for policies requiring a compliant or managed device or token protection, because it always carries the device identity claim they evaluate. It satisfies them on any supported device without relying on browser configuration.

For the bank's LLM gateway, Samir sets `inferenceGatewayOidcAuthFlow` to `broker`. This needs a commercial or Microsoft 365 GCC tenant, and Linux has no broker.